**Q: Claude's contract review is decent, but it doesn't read like ours, and I never know which parts to double-check. Any fixes?**

Each problem has its own fix in Claude Cowork. For style, drop an example you like into the working folder, the folder that holds the contract and your playbook. Claude matches the example's structure and voice. For checking, add this line to your prompt:

```
flag anything you're not confident about
```

Claude's flags then tell you where to look first when you review the draft.